# Code review: money units in a spend limit approval script

This Python snippet prepares a call to the Claude API's beta endpoint for approving a pending spend limit increase request, `POST /v1/organizations/spend_limit_increase_requests/{spend_limit_increase_request_id}/approve`. The organization bills in USD, the author wants a $500 limit, and `result` is the parsed JSON response.

```python
body = {"amount": 500}
spent = int(result["spend_summary"]["period_to_date_spend"])
cap = int(result["spend_limit"]["amount"])
```

**Line 1 has the wrong type and the wrong unit.** The `amount` parameter is the new per-user limit as a non-negative integer decimal string in minor units, which are cents for USD. A $500.00 limit is `"50000"`.

**Line 2 assumes whole cents.** The `period_to_date_spend` field holds the member's spend so far in the current period. Metered usage is not rounded to whole cents, so the string can carry up to three decimal places, as in `"12050.5"`, and `int()` fails on that value. A reading of `"0"` also appears when the spend figure is temporarily unavailable.

**Line 3 ignores nulls.** A spend limit object (type `spend_limit`, ID shaped like `spl_...`) caps metered spend for one scope and period. Its `amount` can be `null`, meaning no numeric cap is configured at that scope, and the effective report then tells whether a limit applies. The unit comes from `currency`, the ISO 4217 code of the organization's billing currency. Both `spend_limit` and `spend_summary` can themselves be `null`.

The revised version:

```python
from decimal import Decimal

body = {"amount": "50000"}

summary = result["spend_summary"]
spent = Decimal(summary["period_to_date_spend"]) if summary else None

limit = result["spend_limit"]
cap = int(limit["amount"]) if limit and limit["amount"] is not None else None
```